`meetingSDKDemo` is the executable of the demo in the Zoom plugin's Linux Meeting SDK guide. It is built with CMake and make. Starting in the `demo` folder, `cmake -B build` prepares the `build` directory, `make` is run inside that directory, and the program is then launched from the neighbouring `bin` directory.

```bash
cd demo
cmake -B build
cd build
make
cd ../bin
./meetingSDKDemo
```